New sessions, messages, and tool confirmations for one agent all start returning `400`, and its open sessions report `status` as an object where a string used to be. On a self-hosted Claude Managed Agents server, this combination is what you see while the agent is paused. Clients that monitor sessions should accept both forms of the field, which C# and Go spell `Status`.